The `version` field on a Claude Managed Agents agent update is optional, as of July 22, 2026. Supplying it turns on optimistic concurrency: the update is checked against the version you name, and a mismatch returns a 409 error. Leaving `version` out skips that check, and the update is applied unconditionally.